**Triage as a separate pass**

Triage, in the Claude Cookbook vulnerability detection agent (Python Claude Agent SDK, April 22, 2026), is its own pass that runs after the find agent finishes. A fresh `query()` call re-reads the code, verifies each finding against the actual lines, collapses duplicates by root cause, and derives severity again from reachability across the threat model's trust boundaries. It deliberately does not inherit the find agent's severity scores, because re-verifying and re-scoring independently catches overconfidence cheaply.